A bench scientist has budget to make only a handful of designed proteins. She plans to sort the candidates by the prediction software's confidence score and assume that the top one grips the target hardest.

The honest-limits language of binder-gauntlet, Anthropic's miniprotein binder design skill in the `life-sciences` repository, separates two uses of that score. It states: "Published calibration says confidence filters of this kind raise wet-lab hit rates (roughly an order of magnitude over physics-only filtering) and do not predict affinity or rank binders by strength."

Filtering on a structure predictor's confidence is therefore useful to her, because published calibration says it improves the rate of hits in the lab, by roughly an order of magnitude compared with filtering on physics alone. Sorting by that confidence does not tell her how tightly a design binds, and it does not order binders from strongest to weakest.